Previewing a storefront before anything goes live is one thing that a richer visual editor will allow, along with designing that storefront. Anthropic labeled the editor "coming soon" when it introduced its proactive agent app, Claude Duet. The planned editor concerns Shopify, where the app is already able to set up a user's store, design it and manage it.